`/claude-api migrate`, the model migration subcommand of the `claude-api` Agent Skill, includes effort calibration. It recommends a starting point for the `output_config.effort` request setting that suits the target model. On Claude Opus 5, for example, the recommendation is the default value, `high`. On Claude Opus 4.8 and Claude Opus 4.7, it is `xhigh` for coding and agentic use cases.